The CI job for an apartment-maintenance ticketing app keeps creating the same Claude agent again on every run. Wen finds the cause in `.gitignore`: someone excluded a generated JSON file, taking it for build output.

That file is `claude-lock.json`, the lockfile of `ant apply` (CLI 1.30.0 or later). It records the ID of the resource that each file created, along with the organization and workspace where the resources live. The next run, on a laptop or in CI, reads it to find those resources and update them. A fresh CI checkout without it has no record of them, so they are created anew.

Wen removes the ignore rule and commits the lockfile alongside the resource files. She also confirms that it sits at the repository root: the first `ant apply` writes it to whichever directory the command is run from, so that run should start at the root.